**How a bootstrap response applies in Claude Desktop on 3P**

A bootstrap response is the configuration that Claude Desktop on third-party (3P) fetches from a bootstrap server the device points to. When one is available, it is the effective configuration. A key that the server can set but leaves out of the response counts as unset, and the app doesn't inherit its value from the profile. There is a limit on the response's reach: where a profile sets only app-behavior keys, the app ignores the response's values for the keys that it takes from the profile alone.